**Stack or heap for raw data in the Zoom Video SDK for Linux**

Raw data in the Zoom Video SDK for Linux has two memory modes, stack and heap. Heap mode is spelled `ZoomVideoSDKRawDataMemoryModeHeap` in C++ code, and stack mode is spelled `ZoomVideoSDKRawDataMemoryModeStack`. Neither constant puts an underscore before the final word. As documented by the Zoom plugin in Anthropic's knowledge-work-plugins repository, the pair makes up the whole of the enum `ZoomVideoSDKRawDataMemoryMode`.

```cpp
ZoomVideoSDKRawDataMemoryModeStack  // stack
ZoomVideoSDKRawDataMemoryModeHeap   // heap
```